A Contributor to the Anthropic SDK for Rust who wants a message kept outside the contributor terms can conspicuously mark it, or designate it in writing, as "Not a Contribution." Without that label, electronic, verbal or written communication sent to Anthropic, PBC or its representatives is covered. Examples include mailing lists, source code control systems and issue trackers run by or for the company to discuss and improve its products (the "Work"). This is the meaning of "submitted" in the project's Individual Contributor License Agreement v2.2.